**`workspace_ids` and `api_key_ids` filters (Python SDK)**

`workspace_ids` and `api_key_ids` are list filters on `client.beta.organization.analytics.usage.list` in Claude Platform's beta Usage and Cost Analytics API. Used together, they keep only usage that matches both. Without time buckets, `group_by=["service_tier"]` returns one row per tier spanning the full range.

```python
client = anthropic.Anthropic()

rows = client.beta.organization.analytics.usage.list(
    starting_at="2026-09-01T00:00:00Z",
    ending_at="2026-09-08T00:00:00Z",
    workspace_ids=["wrkspc_01JwQvzr7rXLA5AGx3HKfFUJ"],
    api_key_ids=["apikey_01Rj2N8SVvo6BePZj99NhmiT"],
    group_by=["service_tier"],
)

for row in rows:
    print(f"{row.group.service_tier}: {row.usage.total_tokens}")
```

The List Workspaces and List API Keys endpoints provide the IDs, as does the Claude Console.